**If thinking text is omitted, why do I still get `thinking_delta` events from Claude?**

*Display is `"omitted"`, so I figured the block would skip straight to the signature. Instead my UI draws empty bubbles.*

That is expected on the Claude Messages API. When the thinking display setting is `"omitted"` or `"updates"` (beta), a thinking block that holds reasoning still streams at least one `thinking_delta` whose `thinking` string is empty, followed by its signature in a `signature_delta`:

```sse
event: content_block_delta
data: {"type": "content_block_delta", "index": 0, "delta": {"type": "thinking_delta", "thinking": ""}}
```

Render a bubble only after non-empty text has arrived. Keep reading the block after an empty delta, though, because a block that does have text can also start with empty deltas. `"omitted"` is the default on Claude 4.7 and later models and on Claude Mythos Preview.